Aisha, a platform engineer, likes to type every setup command herself so that she can write them into her team's runbook. She wants to bring up a chat bot without a guided walkthrough.

The Slack × Claude Managed Agents quickstart (`managed-agents/slack` in anthropics/claude-quickstarts) offers a manual path:

```bash
ant auth login                  # or export ANTHROPIC_API_KEY
ant apply agents environments   # creates the agent + environment, records their IDs in claude-lock.json
cp .env.example .env            # then follow the local dev checklist in skill.md for the Slack and webhook halves
bun run dev
```

The first line authenticates the `ant` CLI, and exporting `ANTHROPIC_API_KEY` is the alternative. The second creates the Managed Agent, which Anthropic runs, along with its environment. After copying `.env.example` to `.env`, Aisha follows the local dev checklist in `skill.md` for the Slack and webhook halves. The last command, `bun run dev`, starts the server.